The Bundle target ID, which starts with `btgt_`, identifies one attachment of a Claude Tag Bundle (a named set of access for Claude) to a Slack channel or workspace. A detach request sends it together with the Bundle's own ID, which starts with `capp_`. To get the target ID, look up where the Bundle is attached. That lookup also reveals other attachments, and Claude keeps the access through any of them that still applies. Detaching is part of the Claude Tag API, a beta for Claude Enterprise organizations only.